## The streaming tool runner's treatment of truncated text

`client.beta.messages.tool_runner(..., stream=True)` is the streaming form of the beta tool runner in the Claude API's Python SDK. If Claude's text answer is truncated, the runner treats it simply as the final message. An application reads it with `stream.get_final_message()` like any other turn and can inspect its `stop_reason`. Since that value is neither `tool_use` nor `pause_turn`, code that mirrors the history appends the message and stops, without calling `generate_tool_call_response()`.